**Git for Windows and Claude Code**

Git for Windows is an optional install that is recommended when Claude Code runs on native Windows. Its benefit is that it lets Claude Code use the Bash tool for shell commands. If Git for Windows is missing, Claude Code uses PowerShell as its shell tool instead. The recommendation doesn't extend to WSL (Windows Subsystem for Linux): a Claude Code setup inside WSL does not need Git for Windows. The download is at https://git-scm.com/downloads/win.